**Decision guide: adaptive thinking or `budget_tokens` in the Claude API?**

Extended thinking lets a Claude model reason before it answers. The Claude API has two ways to configure it: adaptive thinking, written `thinking: { type: "adaptive" }`, and a thinking budget, set through `budget_tokens`. The model determines which one to use.

| Model | Use | Status of `budget_tokens` |
|---|---|---|
| Fable / Mythos 5, 5.1, 5.2 | adaptive | removed, 400 if sent |
| Opus 4.7 and later | adaptive | removed, 400 if sent |
| Sonnet 5 and later | adaptive | removed, 400 if sent |
| Claude Haiku 5.5 | adaptive only, on by default | 400 if sent |
| Opus 4.6, Sonnet 4.6 | adaptive | deprecated |
| Older models | `type: "enabled"` with a budget | the way to enable thinking |

Adaptive thinking is the recommended choice on Fable and Mythos 5/5.1/5.2, on Opus 4.6+, and on Sonnet 4.6+. Opus 4.6 and Sonnet 4.6 sit at the boundary: the budget parameter is deprecated there but has not been removed, and new code should still go adaptive. Claude Haiku 5.5 supports no mode other than adaptive thinking and runs it without being asked.

For an older model, the TypeScript request includes a budget with two limits. The number must be 1024 or more, and it must be smaller than `max_tokens`:

```typescript
const response = await client.messages.create({
  model: MODEL_ID, // an older model that uses thinking budgets
  max_tokens: 16000,
  thinking: { type: "enabled", budget_tokens: 4096 },
  messages: [{ role: "user", content: "What is 27 * 453?" }],
});
```

Here 4096 satisfies both limits. A budget of 16000 would break the second rule, because it equals `max_tokens`.